**Q: When triaging a Zoom Video SDK problem, I assume it's worth checking which credentials and join values the developer actually has. Is that part of the Zoom plugin's guidance?**

It is. The Zoom plugin in Anthropic's knowledge-work-plugins repository has a Video SDK reference, "Forum-Derived Top Questions (Video SDK)", and one of its ask-first routing questions covers the inputs the developer has. It names six: `sdkKey`, `sdkSecret`, `topic`, `userName`, `password` and the signature. Only one carries a qualifier: `sdkSecret` is marked server only. This question sits alongside the reference's other routing questions, which ask about the platform, the UI style and what the developer is building.